**Preparing to issue an Agent Proxy key**

Issuing a new Agent Proxy key for Claude Code's self-hosted Agent Proxy has two prerequisites. First, the command or script that will write the key must be ready to run. Second, you must have confirmed the location that it writes the key to. Both happen before the key is issued, not after. On a Linux VM, for example, the writer is the `save-agent-proxy-key` script, which you start first so that it is waiting for the key, and the destination is the existing key file.